**Q: If Claude Code listens to my WebSocket feed, what does Claude see for multi-line JSON, binary frames, or a dropped socket?**

In a Monitor tool WebSocket watch, each kind of socket activity either becomes an event or ends the watch:

* **Text messages**: each is one event, even when it spans multiple lines.
* **Binary messages**: Claude receives a placeholder line such as `[binary frame, 512 bytes]`.
* **Messages larger than 1 MiB**: the watch ends.
* **Socket close**: the watch ends, and Claude receives the close code.

Because one oversized message is enough to stop the watch, subscribe to a filtered feed where the server offers one.